A trip-planning app routes hard turns to Claude Fable 5.1 and sends follow-up turns in the same conversation to Claude Fable 5, an earlier model. The app replays the full history each time, and the developer assumes that the reasoning from the hard turns reaches the older model.

It doesn't. Thinking blocks, the parts of a response that hold the model's reasoning, are bound by model when they come from Claude Fable 5.1 or Claude Mythos 5.1. They are preserved across turns only for the model that produced them or for a newer one. When such a block is replayed to an earlier model, the Claude API drops it.

To keep the reasoning in play, the app should send later turns to Claude Fable 5.1 or a newer model. To see the drops, it can send the `thinking-binding-controls-2026-08-01` beta header, which reports them in the `input_transformations` response field.